**`errored` results in Message Batches under linked billing**

An `errored` batch result carrying `invalid_request_error` is what Message Batches return for a request in the batch that bills a customer through linked billing, a Claude Platform beta. Resubmit the request billed to your own organization. That option doesn't exist for organizations that Anthropic has limited to billing customers, which can't pay for requests themselves or use Message Batches.